A `tool_result` block is how the Python Model Context Protocol (MCP) tutorial client (2026-07-28 version) reports a completed tool call to Claude through the Messages API. Its `tool_use_id` names the request being answered, its `content` comes from `tool_result_content`, a helper that converts MCP content blocks into Messages API blocks, and its `is_error` mirrors the flag on the MCP result. Once every call of the turn has run, two messages are added to `self.messages`: the assistant reply first, then a user message holding the results.

```python
tool_results.append(
    {
        "type": "tool_result",
        "tool_use_id": tool_use.id,
        "content": tool_result_content(result),
        "is_error": bool(result.is_error),
    }
)
```

```python
self.messages.append({"role": "assistant", "content": response.content})
self.messages.append({"role": "user", "content": tool_results})
```